**Six nested attributes shared across three entries**

Six read-only nested attributes repeat without variation under several entries of the Slack workspace resource in the public beta Anthropic Terraform provider. Two have "default" in their names, three have "channel", and one has "workspace":

```text
default, slack_default
slack_channel, slack_grid_channel, slack_parent_channel
slack_workspace
```

The resource is `anthropic_beta_claude_tag_slack_workspace`, and the same set of six appears under its `sources.reply_mode`, `sources.model` and `sources.instructions` entries. A reader who knows the attribute names under one of these three entries therefore knows them under the other two.